**"Can't switch to the default model" in Claude Code**

"Can't switch to the default model" is a Claude Code error that appears after you pick the Default model, for example by selecting the Default row in the `/model` picker or typing `/model default`. It means Claude Code refused the switch under your organization's managed settings, the configuration an administrator controls. The session keeps its current model. The wording after the colon names the cause: a `deniedModels` list, an `availableModels` allowlist, or managed settings that couldn't be read. A session that fails to start with `Claude Code can't start` under these settings has a separate error.